**Storing `rating` as a boolean**

*Plan: `ok = rating == "passed"`, everything else shows red. Good enough for Compliance API Security posture controls?*

It would paint controls red that aren't rated as failures, because `rating`, the control's result, takes more values than a boolean can hold. The example response shows two such cases. `allowed_invite_domains` has `descriptive` as both status and rating, reports the value "example.com", and has a `null` `desired_state`, meaning no recommended value exists for that organization. `oauth_conditional_access` has `not_attested` as both status and rating, with `setting_name` and `current_value` both `null`. Store the string itself, give `descriptive` and `not_attested` their own display, and let those three fields accept `null`.